# Admin briefing: what a first Claude Tag DM can reach and start

When a full Slack workspace member with no connected Claude account opens a one-to-one DM with Claude Tag, the organization may pay for it. That requires a workspace paired to the organization, the restriction toggle off, direct messages allowed and Claude on for the workspace. Three points describe the exposure.

**Access.** The session acts as Claude itself, in the manner of a channel session. To predict what it can reach, look at a channel the same member creates in that workspace, because the DM gets the same bundles. A bundle is an admin-managed set of credentials, domain entries, repository grants and plugins. The session has no personal connectors, since the member has no Claude account.

**The greeting.** On the member's first visit, Claude can offer a short morning brief and an end-of-day wrap.

| Button | What is set up | The member's 7-day limit |
| :- | :- | :- |
| **Start** | Two scheduled messages that read Slack only | Starts, if it hasn't already |
| **No thanks** | Nothing | Starts later, when the member sends Claude a message |

The scheduled messages bill to the organization and count within the member's ordinary limits of time, spend and sessions.

**The spend ceiling.** Each member's DMs stop at $50 of usage unless the **Default spend limit** is lower. That setting, at `claude.ai/admin-settings/usage/claude-tag`, is the limit for each channel without its own. A value of $15 would stop each member's DMs at $15, and a value of 0 keeps all of these DMs off the organization's bill. The other two limits, 7 days and 50 sessions, apply as well, and the first one reached ends the paid DMs.